**Q: I want my own version of `grep` in Claude Managed Agents. Can I define a custom tool under that name, or maybe `mcp__grep`?**

Neither works; both get a 400. A custom tool, meaning one that your application runs, can't share its name with a built-in agent tool. In `agent_toolset_20260401` those names are `bash`, `read`, `write`, `edit`, `glob`, `grep`, `web_fetch` and `web_search`. Two prefixes are also rejected with a 400: `mcp__` and `ant__`. That rules out `mcp__grep` and `ant__grep` alike.

Choose a name that avoids all three rules, for example `search_code`, and put it in the `name` field of your `"type": "custom"` entry.